# Worked Example: Loading `code-review` from a User-Supplied URI

A user gives an MCP host the URI `skill://code-review/SKILL.md` on a server that declares the Skills extension (`io.modelcontextprotocol/skills`). The URI could equally have come from another skill or from server instructions. The requests use protocol revision `2026-07-28` or later and omit the required `_meta` for brevity.

The host has no `skills/list` entry to reuse, so it looks the skill up:

```json
{"jsonrpc": "2.0", "id": 2, "method": "skills/get", "params": {"uri": "skill://code-review/SKILL.md"}}
```

It retains the returned entry, including the manifest of file URIs, digests and sizes. If approval is required, it asks the user to approve this skill and manifest. Next it reads the instructions:

```json
{"jsonrpc": "2.0", "id": 3, "method": "resources/read", "params": {"uri": "skill://code-review/SKILL.md"}}
```

```json
{
  "jsonrpc": "2.0",
  "id": 3,
  "result": {
    "resultType": "complete",
    "contents": [
      {
        "uri": "skill://code-review/SKILL.md",
        "mimeType": "text/markdown",
        "text": "---\nname: code-review\ndescription: Review code using the team's checklist.\n---\n\n# Code review\n\nRead `references/checklist.md`, then review the diff.\n"
      }
    ],
    "ttlMs": 300000,
    "cacheScope": "public"
  }
}
```

The manifest gives this file a size of 149 bytes. The host verifies the byte size, the digest and the frontmatter, and then loads the verified instructions into the model along with their server origin. A skill chosen by the model instead of the user follows the same path.

The instructions mention `references/checklist.md`. Relative references resolve against the skill's root directory, so the target is `skill://code-review/references/checklist.md`. When that file is requested, the host sends another `resources/read` to the same server, since all skill reads use the originating server.